**Finding out how many tokens a Message contains**

To learn the number of tokens in a Message on the Claude platform, a caller uses a dedicated endpoint in the beta Messages API. Its path extends the path for creating messages, `/v1/messages`, with the segment `count_tokens`, and it uses the `POST` method. The full form of the call, listed as "Count tokens in a Message", is:

```
POST /v1/messages/count_tokens
```